Requests for customer A and requests for customer B carry the same user profile ID when a Claude Platform application uses one profile for everything under Enterprise Frontier Safeguards (EFS). Nothing in that profile distinguishes A from B. Your own logging fills the gap: write down whichever ID you use for the customer alongside each message ID. This logging is part of running the whole-application user profile path.